After changing three settings in a row, a developer on a school timetable app still sees the same two words in her GitHub Actions log when the job tries to reach the Claude API: `Authentication failed`. The unchanged text tells her nothing about which setting is wrong. The job uses Workload Identity Federation (WIF), which exchanges GitHub's identity token for an Anthropic access token. A denied exchange returns an opaque `401` `authentication_error` with that fixed message, whichever check failed.

The place to look is the authentication history page in the Claude Console, at `platform.claude.com/keys/workload-identity?tab=history`. In most cases, the entry for the attempt shows the deny reason. For example, `match_subject_prefix` appears when the `sub` claim of GitHub's token does not match the format that her federation rule expects.